`ResourceTemplate` is a type in the Model Context Protocol (MCP) schema, version 2026-07-28. It is a template description for resources available on a server, and it appears as an entry in the `resourceTemplates` array of a `resources/templates/list` result. Two fields are required, `name` and `uriTemplate`, and the other six are optional:

```typescript
interface ResourceTemplate {
  icons?: Icon[];
  name: string;
  title?: string;
  uriTemplate: string;
  description?: string;
  mimeType?: string;
  annotations?: Annotations;
  _meta?: MetaObject;
}
```